Partway through a month, the Claude API begins refusing requests that an app bills to a linked customer. Among the usual causes are two spending ceilings on the customer's side. The customer's entire Claude organization may have hit its monthly spend limit, or the app may have used up the monthly amount that the customer chose to allow it. The second ceiling is the optional spend cap, which a customer can set for a developer's app in Linked billing, currently in beta.